**We're rolling out Claude Cowork at my company, and people are asking whether plain Chat still has a place. When should they use it?**

Anthropic's deployment guide recommends Chat for quick exchanges: a question, a rewrite or a quick brainstorm. Its reasoning is that Chat is fast, conversational and needs no setup.

The guide's examples are tasks that come up in the flow of work. Someone reading a dense PDF can ask for the one-sentence takeaway. A person heading into a meeting can sanity-check a claim beforehand, and someone who walked into a long Slack thread cold can ask Claude to make sense of it.